**Two things confuse me about scheduling in Claude Managed Agents. Do I convert my cron time to UTC myself, and how does the agent know what to do when it fires?**

You don't need to convert anything, because a deployment's `schedule` carries its own `timezone` next to `type` and `expression`. The task comes from `initial_events`, which the deployment pairs with the schedule. In this fragment of a CreateDeployment request, a `user.message` supplies the instruction:

```json
{
  "initial_events": [
    { "type": "user.message", "content": [{ "type": "text", "text": "Run the weekly compliance scan." }] }
  ],
  "schedule": {
    "type": "cron",
    "expression": "0 20 * * 5",
    "timezone": "America/New_York"
  }
}
```

The full request also requires `agent` and `environment_id`. Deployments are part of the Managed Agents beta (`managed-agents-2026-04-01`).